**How a script knows that Claude Tag accepted a removal**

Two signals show that a Slack channel was removed from Claude Tag. Later requests with its `slch_` ID come back as `404`, and the delete request itself returns a three-field confirmation such as `{"type": "slack_channel_deleted", "slack_channel_id": "slch_011CZkZmRt4vNq8sHbYw2KdX", "id": "slch_011CZkZmRt4vNq8sHbYw2KdX"}`. That object is the response of Remove Slack Channel, an endpoint in the beta Claude Tag API that is limited to Claude Enterprise organizations.